**Q: My understanding is that Claude can edit things in Breezing but can't remove anything. Have I got that right?**

Yes. The Breezing connector for Claude never deletes records. Destructive actions stay in the Breezing dashboard, so removing something from your crypto accounting data is done there and not through Claude. The connector does write data in other ways: Claude can categorize transactions, create and apply rules, lock closed periods, and use tools such as `contacts_update` and `company_update`. For those changes, Breezing's Claude marketplace listing says that every tool that changes data is flagged, so Claude asks you to confirm before it writes.